Getting a short clip onto social media can involve writing copy suited to the platform and then posting the clip or scheduling it. In Claude, these steps can all be done from chat through the OpusClip plugin, which publishes to the user's connected social accounts. The plugin's listing claims coverage of the whole workflow, beginning with a raw upload and ending with a published short.